Each screenshot an application hands back to Claude during desktop control is billed as image input, and so is each zoom image. The results of executed actions that return to Claude add tokens too, all beyond the overhead of defining the tool. Bash and text editor tools running alongside are counted separately, with their own token costs. These charges follow standard tool use pricing, which is the pricing that applies to the computer use tool.